**Q: We run with zero data retention. Can we keep it on and still use Covered Models?**

Only with Anthropic's express authorization. Under Anthropic's Business Associate Agreement (BAA) guidance for commercial customers, Covered Models require 30-day data retention. They aren't available with zero data retention (ZDR) enabled unless Anthropic has expressly authorized it for your organization.

The same limit applies inside Claude Code. While your organization has ZDR for Claude Code, Claude Code can't use Covered Models, again unless Anthropic has expressly authorized it for your organization. Without that authorization, you have to choose between keeping ZDR and having access to Covered Models.